A self-set monthly spend limit lets an organization control Claude API costs below the cap of its usage tier. To configure it, open Spend limits in the Claude Console at platform.claude.com/spending/spend-limits, find the organization's **Monthly spend limit**, click **Adjust limit** or **Set limit**, and enter a new value. The value cannot be higher than the current tier's spend cap, which is the most the organization can spend on the API in a calendar month.